Mechanics at a bus depot troubleshoot faults with an assistant that queries service records through tools. To keep the history tidy, its loop discards every reply piece that looks blank or isn't meant for the user. Several diagnoses are still open as the depot switches from Claude Opus 4.8 to Claude Fable 5.2.

The discarded pieces include `thinking` blocks, which hold the model's reasoning. Claude Fable 5.2 always runs with adaptive thinking, and in a tool-use loop its `thinking` blocks must go back to the API unchanged, together with the tool results. Empty blocks count too, so the filter has to leave them in place.

The open diagnoses don't need restarting. Claude Fable 5.2 reads thinking blocks from earlier Claude Opus 4.8 turns, so a conversation moved onto `claude-fable-5-2` keeps that reasoning.